A contributor to the Model Context Protocol (MCP) project is drafting a proposal about automating account setup. He wants to mention the right people on GitHub instead of guessing at usernames, and he needs to know who heads the group that handles the project's shared tooling.

That group is the MCP Infrastructure Working Group, and it has three initial Leads:

- David Soria Parra (DSP) of Anthropic, on GitHub as @dsp and @dsp-ant
- Den Delimarsky of Anthropic, on GitHub as @localden
- Sambhav Kothari of Bloomberg, on GitHub as @sambhav

Each of them is listed with the term "Initial". Two work at Anthropic and one at Bloomberg, and David Soria Parra has two handles. The group will record additional members and their participation levels as they join.